**A reference file for writing a slash command as a skill**

A plugin author who wants to see a Claude Code slash command written in the `skills/<name>/SKILL.md` layout, along with the frontmatter options (the YAML fields at the top of the file) that it can carry, has a worked sample from Anthropic. The sample is a user-invoked skill named `example-command`. It lives in the GitHub repository `anthropics/claude-plugins-official`, inside the example-plugin, at this path:

```
plugins/example-plugin/skills/example-command/SKILL.md
```